**Two fields named `type` in a Managed Agents webhook. Which one do I branch on?**

Branch on the inner one, `data.type`. The outer `type` in a Claude Managed Agents webhook payload is simply `"event"`, which labels the envelope and can't distinguish one notification from another. The kind of thing that happened, such as `session.status_idled` or `vault_credential.refresh_failed`, is in `data.type`. Those are also the values an endpoint subscribes to in the Console.

In the Python SDK, with `event` returned by `client.beta.webhooks.unwrap()` after signature verification:

```python
data = event.data
match data.type:
    case "session.status_idled":
        session = client.beta.sessions.retrieve(data.session_id)
        notify_user(session)
    case "vault_credential.refresh_failed":
        alert_oncall(data.vault_credential_id)
```

Here `notify_user` and `alert_oncall` stand for your own functions.